**Pre-launch checklist for a new Claude environment**

Work through these items before sending production traffic. None of them concerns prompt content.

**1. Certificate pins.** Search your clients and proxies for pinned leaf or intermediate certificates for `api.anthropic.com`, `platform.claude.com`, and `claude.ai`, and remove them. The TLS certificates for these three hosts are changing to P-384 keys. Most clients need no changes, but confirm support rather than assuming it.

**2. P-384 handshake.** `https://code.claude.com/docs` uses P-384, so it serves as a test target. Request it through the client, proxy, and TLS settings that will carry your Claude traffic. A handshake error such as `wrong curve` means you must enable TLS 1.3 or the P-384 curve, `secp384r1`. TLS 1.3 is the recommended choice, and the Claude API will require it in the future.

**3. AWS accounts (Claude Platform on AWS only).** If all requests come back with `"Outbound web identity federation is disabled for your account"`, run this command one time in each AWS account:

```bash
aws iam enable-outbound-web-identity-federation
```

**4. Workspace retention.** If the chosen model requires 30-day data retention, call it from a workspace where 30-day retention is enabled. Review what else runs there first, because the setting covers that workspace's requests to all models.

**5. Claude Mythos models.** A missing retention setting shows up on these models as a 404 `not_found_error`, where other models return a 400. The same 404 can mean that you lack access to the model. Ask your account team to confirm access before you enable retention.